**Q: Claude Code via Microsoft Foundry. Need cost per developer. Options?**

You have three, and they apply equally to Microsoft Foundry, Amazon Bedrock, and Google Cloud's Agent Platform:

- **OpenTelemetry export** sends metrics from every developer's machine to an observability stack you run.
- **A self-hosted Claude apps gateway** attributes usage to each user and supports per-user spend limits.
- **An LLM gateway** is a proxy that carries all Claude Code traffic and tracks spend per key.

Anthropic's analytics dashboards and the Claude Code Analytics API are not alternatives here. Claude Code doesn't send metrics from your cloud to Anthropic, so those tools don't cover usage on these providers.